**Q: I'm pretty new to all this. If I hook Revyl up to Claude, what can I actually look at about our apps?**

Once Revyl is connected to Claude, there are three kinds of information you can pull up. You can list your organization's apps together with their latest builds. You can open the map that Revyl Atlas, the team's shared record of how the software behaves on real devices, keeps of an app's screens and flows. And you can check which device sessions are currently running on Revyl's cloud devices. The organization whose apps appear is the one you chose when you signed in with your Revyl account.